**Q: So when I enroll a contact through the Common Room compose-outreach skill, the email Claude drafted for me is the one that goes out, right?**

A: No, and what goes out depends on the sequence. If it uses RoomieAI prompts, the skill has Claude fetch each contact's draft with `commonroom_get_message_drafts` (up to 10 contacts per call), compare it with the chosen hook, and propose edits that work the hook in while keeping the admin's prompt and voice. The final snippets fill RoomieAI slots in the sequence's own template and are not the whole email. Those edits stay on the contact and are used in later enrollments too. If the sequence has no RoomieAI prompts, its existing content is sent, not the drafted email. Claude is told to say which of these applies.